**Am I right that adding people to a Zoom meeting's registration in bulk has a different OAuth scope from adding one registrant?**

Yes. The granular scopes reference in the partner-built Zoom plugin for Claude lists `meeting:write:batch_registrants` for "Perform batch registration" and `meeting:write:registrant` for adding a single meeting registrant. The other registrant operations have scopes of their own: `meeting:read:registrant` gets one registrant, `meeting:read:list_registrants` lists them, `meeting:update:registrant_status` updates a registrant's status and `meeting:delete:registrant` deletes one. Each of these six Zoom granular OAuth scopes is also listed with `:admin` and `:master` variants, such as `meeting:write:batch_registrants:admin` and `meeting:write:batch_registrants:master`.